**How do I stop a batch I already submitted to the Claude API?**

Send a POST request to the Cancel a Message Batch endpoint: `POST /v1/messages/batches/{message_batch_id}/cancel`. The endpoint has one path parameter, `message_batch_id`, a string holding the ID of the Message Batch you want to cancel. For a batch whose ID is `msgbatch_013Zva2CMHLNnXjNJJKqJ2EF`, the URL looks like this:

```
POST https://api.anthropic.com/v1/messages/batches/msgbatch_013Zva2CMHLNnXjNJJKqJ2EF/cancel
```

The method is POST, and the action is named by the `/cancel` suffix on the path. The call works as long as the batch's processing has not yet ended, and it returns a `MessageBatch` object describing the batch. Requests that are in progress and non-interruptible may still complete.